A dashboard that tries to show how many tokens an agent has left cannot read that number from a Claude API response. Nothing in `usage` holds it, no other response field reports it, and the SDK has no method for it. The application has two options of its own: add up the token usage of every request in the loop, or hand its own number to the next request with `remaining` when a budget must cross a compaction. This is how task budgets behave (beta, header `task-budgets-2026-03-13`), since their countdown is shown only to the model.